**An error reply does not always mean an old server**

Fatima's research assistant talks to lab-equipment servers over the Model Context Protocol (MCP). Her client treats any error on its first request as a sign of an older server and switches to the handshake. Against one up-to-date server, the handshake then fails too.

MCP revision `2026-07-28` gives one rule for stdio and Streamable HTTP. A recognized modern JSON-RPC error, such as `UnsupportedProtocolVersionError` (code `-32022`), identifies a modern server, one that uses per-request metadata. The client retries with a supported version rather than falling back. Anything else identifies a legacy server, one that expects the `initialize` handshake of `2025-11-25` and earlier.

Fatima's server had returned `UnsupportedProtocolVersionError`. She changes the client to examine the error first. For this error it picks a mutually supported version from `supported` and retries, and it falls back only when the failure is not a recognized modern error.